**Printing a flagged message as JSON with Python**

To see the stored message and its recorded sender for a Safety Case that Anthropic sent you, copy an `item_id` from the case's `transcripts` and pass it to the beta Safety Cases API. Create the Python client with no arguments; on Claude Platform it uses the `flagged_messages:read` token from your CLI sign-in or federation settings, provided `ANTHROPIC_API_KEY` and similar overriding variables are unset.

```python
import anthropic

client = anthropic.Anthropic()

item_id = "msg_01XFDUDYJgAACzvnptvVoYEL"
item = client.beta.compliance.review.items.retrieve(item_id)

print(item.to_json())
```

The method doing the read is `client.beta.compliance.review.items.retrieve`.